**Quoting earlier advice in a follow-up message**

*Hey all. My app lets users "reply to" any message, and it includes the quoted content in the new event. For advisor messages in Claude Managed Agents (beta), that content is `[{"type": "redacted"}]`. I figured the server would swap the real advice back in. OK to send?*

Strip it out before sending. `redacted` blocks travel only from the platform to your client, and any event your client sends that contains one is rejected with a 400.

The block is what clients see when the advisor, the model that the primary thread consults mid-turn, has a redacted policy. The agent has already read the full advice server-side, so a user's reply can refer to it in ordinary text within a `user.message` event.